The proxy in the MCP tunnels quickstart (Claude Platform, research preview) listens according to `listen_addr: ":8080"`, and one other service in `docker-compose.yaml` is aimed at that same port. That service runs `tunnel --no-autoupdate run --url http://localhost:8080`, declares `network_mode: "service:mcp-proxy"`, lists `TUNNEL_TOKEN` by name alone under `environment`, and uses the policy `restart: unless-stopped`. It is the proxy's partner in the two-container tunnel stack, `cloudflared`.